Extended thinking in Claude 4 models had a specific default output as of May 22, 2025. The Claude API returned a summary of Claude's full thinking process. The full thinking was returned as well, but in encrypted form, and it was placed in the `signature` field of the `thinking` block output.